**My Python dispatcher handles both shell commands and our own inventory function. Which half survives a move to Claude Managed Agents?**

Only the inventory half. A Messages API loop makes you handle every tool: iterate the `tool_use` content blocks, run each one, and loop back with `tool_result` messages.

```python
for block in response.content:
    if block.type == "tool_use":
        result = execute_tool(block.name, block.input)
```

Claude Managed Agents (beta) splits that job. Built-in tools run automatically inside the session sandbox, which covers code execution, file operations and bash, so the shell branch of your dispatcher goes away. Your inventory function is a custom tool, and custom tools are the only ones you handle. The session emits an `agent.custom_tool_use` event, your client runs the function, and it replies with `user.custom_tool_result`.